**Logging MCP, skill and plugin names without tool inputs**

Claude Code's OpenTelemetry output can record MCP, skill and plugin names while leaving tool inputs out. The names appear in three kinds of event: tool events, `skill_activated` and `plugin_loaded`. This logging became available in Claude Code 2.1.352, and the option that provides it is named `OTEL_LOG_TOOL_NAMES`.